**Q: With several MCP servers in one Claude Messages API request, how does a toolset know which server it belongs to? By URL?**

By name. In the beta MCP connector, an MCPToolset (the `mcp_toolset` object in `tools` that configures a server's tools) has an `mcp_server_name` field. Its value is the `name` you gave an entry in `mcp_servers`.

```json
{
  "mcp_servers": [
    {
      "type": "url",
      "url": "https://mcp.example.com/sse",
      "name": "example-mcp",
      "authorization_token": "YOUR_TOKEN"
    }
  ],
  "tools": [
    { "type": "mcp_toolset", "mcp_server_name": "example-mcp" }
  ]
}
```

Here `"mcp_server_name": "example-mcp"` ties the toolset to the Model Context Protocol (MCP) server whose `"name"` is `"example-mcp"`. If you rename a server, update `mcp_server_name` to match it.